A developer maintains a cost dashboard for a customer-support platform that uses several Claude models with prompt caching. The dashboard multiplies every model's input price by 10% to estimate cache reads, the charge for reading cached prompt content. Some estimates come out too high.

The cache read rate depends on the model:

| Share of base input price | Models |
| :--- | :--- |
| 2.5% | Claude Fable 5.2, Claude Mythos 5.2, Claude Fable 5.1, Claude Mythos 5.1 |
| 5% | Claude Opus 5.6, Claude Opus 5.5, Claude Sonnet 5.6, Claude Sonnet 5.5 |
| 10% | Other models |

The dashboard needs a per-model lookup. Claude Mythos 5.1 has a $10 base input price, so reads cost $0.25 per million tokens, where the flat rule predicted $1. On Claude Opus 5.6, 5% of $4 gives $0.20 per million tokens.